**Why AGENTS.md does not yet behave exactly like CLAUDE.md in Claude Code**

Some facts about Claude Code's instruction-file loader are out of reach for a plugin working with the events available today. That limit produces seven documented gaps between `AGENTS.md` and `CLAUDE.md` handling. They matter only when `AGENTS.md` is actually being loaded, which happens under the default mode `claude-md-or-agents-md` and under `claude-md-and-agents-md`. The other two values of the option, `claude-md` and `managed-only`, are outside their scope. The list of seven appears in the README of agents-md, the built-in Claude Code mod that loads `AGENTS.md` files.